**Q: What are the `-fast` Claude model names I'm seeing in Microsoft Foundry, and which one maps to which model?**

Those are the fast mode model IDs. Fast mode runs the same Claude model with up to 2.5x higher output tokens per second at premium pricing, and on Microsoft Foundry it has dedicated IDs:

| Fast mode model ID | Model |
| --- | --- |
| `claude-fable-5-2-fast` | Claude Fable 5.2 |
| `claude-mythos-5-2-fast` | Claude Mythos 5.2 |
| `claude-opus-5-5-fast` | Claude Opus 5.5 |

On Foundry the deployment sets the speed. To get fast mode, send your requests to a deployment of one of these models and leave the `speed` parameter out. That differs from Messages API calls on the Claude API, where a request opts in with `speed: "fast"`.